**Claude GitHub App permissions and Code Review**

The Claude GitHub App requests a set of permissions that is broader than a review by Claude Code's Code Review uses. The set is shared by other Claude features, such as GitHub Actions. The GitHub organization Owner who installs the app for Code Review approves this requested set on GitHub's install page, after choosing which repositories the app can access.